**I wrote code that replaces the stored connection ID on every Claude login, since each login surely mints a new one. Is that right?**

Each login doesn't mint a new one. A sign-in connection, the lasting link between your app and a user's Claude account, keeps its ID when that user signs in again. For sign-ins that request only sign-in scopes, the result depends on offline access:

- **Offline access approved:** the ID stays, the connection takes on the new scopes, and the earlier tokens end, so save the new refresh token.
- **No offline access:** the connection and its tokens are left as they were.

A new connection does appear after an unlink, once the user signs in and approves offline access again. Signing in with Claude is in beta, so these rules can change.